**Q: I've shipped plenty of web apps, but this time I have a Telegram bot that needs to stay up around the clock. Is the CMO Studio plugin meant only for websites?**

It isn't limited to websites. The CMO Studio plugin in the Claude marketplace includes a component named `cmo-studio`, and its description says to use it "when the user wants to put an app, website or bot online or asks where to host it". Running a Telegram bot 24/7 is one of the examples the description gives, so your case is named directly. Other examples in the same description are deploying a Flask, Django, FastAPI, Node.js or Python project, and GDPR-ready hosting. These uses are as the plugin's listing describes them.